Workspace Developer is the role that permits creating vaults and credentials in workspaces other than the Default Workspace; in the Default Workspace, the `developer` organization role has that permission. Setup of workload authorization grants (WAG), the by-request Claude Managed Agents beta on the Claude API, needs it in the workspace where the agents run. Three authentication methods work: CLI sign-in, Workload Identity Federation, and a Developer API key. Admin API keys aren't supported.